**Q: Odd one: a long-running agent session still has its memory store attached, yet saving new notes stopped working this afternoon. A colleague was tidying up old stores around then. Related?**

That pattern fits an archived store. When a Claude Managed Agents memory store (public beta) is archived, sessions that already had it attached keep the attachment, but the store rejects new memory writes. Your session wasn't disconnected; it has nowhere to save in that store anymore. Archiving can't be reversed, and the archived store can't be attached to new sessions either. Its memories remain readable through the API, so you can copy what you need into a fresh store and attach that one when creating the next session.